**I need a list of people removed from our organization. I was going to key it on email from the Compliance API. Any catch?**

There's one: the email isn't guaranteed. The activity you want from `GET /v1/compliance/activities` is `org_user_deleted`, recorded when a user is removed from an organization. It identifies the member in two ways. `deleted_user_id` is the removed member's tagged ID, which looks like "user_01HX...", and `deleted_user_email` is their email address, provided only when it's known. Both fields are optional and nullable, so build your list to use whichever identifier is present on each record.